**Compaction, explained for someone tuning latency**

*Q:* What does compaction actually do in a long Claude API session, and what is there to tune if I care about response time?

*A:* Compaction replaces the older turns of a session with a summary that the model writes on the server. Writing that summary is a generation in its own right, so it takes time. The main latency lever is therefore which turn waits for the summary, and the aim is to keep that wait off the user's path. There is a quality side too. After compaction the model sees the summary in place of the original turns, so use your eval to check that it still recalls what it needs from earlier in the session.